To find out who asked for a connector, an admin on a Claude Enterprise plan can list the organization's connectors and connector requests, and the results show the person behind each one. This listing is a beta capability that does not cover HIPAA organizations. It comes from the connector endpoints that Anthropic added to the Admin API, announced on December 9, 2026.